**`inference_data_privacy.human_review` in an attach request**

`inference_data_privacy.human_review` is the Admin API workspace field that turns Anthropic Human Review off when set to type `disabled`. It belongs in the request that attaches a customer-owned Google Cloud Storage bucket under Enterprise Frontier Safeguards (beta), since an attach alone leaves review on. In the Python SDK, the entry inside `inference_data_privacy` is:

```python
"human_review": {"type": "disabled"},
```

Two error codes relate to it. For `human_review_on_with_external_storage`, set the field to `disabled` in the same request. For `approval_required`, get Anthropic's approval to turn Anthropic Human Review off.